**Q: My manager just wants to see how active each rep was last month. That's a job for the roi-attribution skill in the Common Room plugin, right?**

No. Activity-only questions belong to the plugin's manager-report skill. The roi-attribution skill is for questions that connect rep activity to Salesforce outcomes. Its intended uses are ROI, attribution, "did Common Room source or influence this pipeline", the impact of a play or a rep on deals, and QBR/EBR value reports.

If your manager later asks whether that activity led to opportunities or won deals, roi-attribution becomes the right skill. A report on the activity alone goes to manager-report.